Prompt caching is prefix-based: a request reads from cache up to the first byte that differs from a previous request. The order of the context therefore matters as well as its content. Anthropic's commerce agents guide divides a request into three segments, ordered by how often they change. The global segment holds most of the system prompt and the tool definitions, stays byte-identical across turns and sessions, and ends with a cache breakpoint. The session segment follows, with per-user context and conversation history. The volatile segment, anything that changes within a session, comes last.